**Kicking off a Managed Agents turn with a listener already in place**

Anything that a Claude Managed Agents session emits before a stream is opened won't come through that stream. For that reason a Python client connects first, submits the user's message while connected, and only then loops over events. This ordering is called stream-first.

```python
message = {"type": "user.message", "content": [{"type": "text", "text": "Run the test suite"}]}

with client.beta.sessions.events.stream(session_id=session.id) as stream:
    client.beta.sessions.events.send(session_id=session.id, events=[message])
    for event in stream:
        ...  # process events
```

Both calls live in the SDK's beta namespace, and `session` is an existing session.